**Warning: Claude Tag memory in a self-hosted environment**

A self-hosted environment runs Claude Tag sessions on the organization's own runners. If containers are shared between sessions, they leave behind session transcripts and Claude Tag memory, including memory from private channels and group DMs. A later session on the same container or disk can read that material and can also change it. To prevent this risk, Anthropic strongly recommends one fresh container or VM per session.